**Q: Our tool is internal only, so no open source license obligations can reach us at all. Right?**

Not entirely, according to the `oss-review` skill in the ip-legal plugin of Anthropic's claude-for-legal repository. The skill defines internal only as software used only inside the company and not distributed outside it, and it agrees that most copyleft does not trigger in that case, because there is no distribution.

Two qualifications remain. AGPL still triggers if users outside the company interact with the software over the network, so an "internal" system with outside network users is not clear of it. The skill also regards attribution for permissive licenses as good hygiene even when nothing is shipped.